To get a Claude Managed Agents session whose agent can answer messages while tool calls are running, add one argument to the call that creates the session. The Python SDK example below uses the beta sessions namespace:

```python
session = client.beta.sessions.create(
    agent=AGENT_ID,
    environment_id=ENVIRONMENT_ID,
    async_tools={"type": "enabled"},
)
```

That argument is `async_tools`. Its value is an object whose `type` is `"enabled"`, and it has to be present in the creation call.